**We plugged our own authorization service into self-hosted Managed Agents, and nobody can find risk detection in the console. Did we misconfigure something?**

Not necessarily. Risk detection, the feature that reviews agent sessions and flags risky ones, is off whenever the server uses your own authorization service.

Two other setups have the same effect: a server configured for several tenants, and a server configured to reject calls that have no workspace. For those two, the startup log contains this text:

```text
risk_detection.serve stays off
```

If you also run one of those setups, search the startup log for that line to confirm the tenant or workspace cause.